**EFS key replacement in two moves and one warning**

Key replacement for a platform using Enterprise Frontier Safeguards (EFS, beta) on Claude Models on Google Cloud (Google managed) has two moves: create another encryption key, then save it the same way a new bucket is saved, signed in as an admin. The warning concerns the key being replaced. Anthropic still needs it for the data already stored, so the platform keeps it working until it expires.